Claude Managed Agents supplied Sentry with a secure agent runtime, sandboxing and lifecycle management, which the software monitoring company would otherwise have spent months building. Sentry needed these pieces because it wanted the root cause analysis from Seer, its AI debugging agent, to become a finished pull request. That step meant running a coding agent, and a coding agent depends on that infrastructure.